Overnight, a translation agency's pipeline bounced one brochure between its drafting agent and its checking agent again and again without ever finishing. The project manager wants to stop that from recurring. Anthropic's April 2026 article on multi-agent coordination patterns lists this among the weaknesses of the generator-verifier pattern, where a verifier rejects output with feedback and the generator revises. Iterative loops can stall: if the generator can't address the verifier's feedback, the system oscillates without converging. Anthropic says a maximum iteration limit combined with a fallback strategy prevents this from becoming an infinite loop. It names two fallbacks: escalate to a human, or return the best attempt with caveats. The agency could cap the rounds and, once the cap is reached, hand the brochure to a staff translator.